The block on long-term Amazon Bedrock API keys is a policy that an administrator writes to stop IAM users from calling Amazon Bedrock, including Claude, with those keys. Such a key is also called a long-term bearer token. The policy holds two Deny statements, because one token works on both `bedrock-mantle` and `bedrock-runtime`. Each statement sets `Resource` to `*` and uses `StringEquals` to require that the endpoint's own condition key equals `LONG_TERM`. The policy stops use of the tokens, not their generation.